`limit` changes meaning between Claude Platform's newer and older organization reports. On the beta Usage and Cost Analytics endpoints (`/v1/organizations/analytics/usage` and `/v1/organizations/analytics/cost`) it is a number of rows, 20 by default and 1,000 at most. On the legacy Admin API reports, `usage_report/messages` and `cost_report`, it is a number of time buckets, and the bounds depend on bucket width:

| Width | Default | Maximum |
| --- | --- | --- |
| `1d` | 7 | 31 |
| `1h` | 24 | 168 |
| `1m` | 60 | 1,440 |